**Where parallel subagents speed work up**

Substantial speedups are possible when subagents work side by side, on the condition that the task naturally breaks into independent pieces. Research that spans multiple sources fits that condition, and so does testing that covers multiple components. Anthropic groups such work under the heading "Parallelizable subtasks" in its January 23, 2026 article "Building multi-agent systems: When and how to use them," where it is one of the signals of outgrowing a single agent.